**Q: We found an overly broad host in production and fixed the environment config. Incident closed?**

Not until you deal with the sessions in flight. In Claude Managed Agents (beta), a session that was already running when you tightened its environment can keep the old limits until it ends. Those sessions may still reach the host you just removed from `allowed_hosts`.

Finish the fix in two steps after the environment change. Stop the sessions that were already running, and start new sessions to take over the work. Apply the same routine any time you tighten an environment, for example when moving its `networking` type from `unrestricted` to `limited`.